**Q: My Claude Managed Agents session has answered. I just want the back-and-forth as readable text in my shell, without JSON around it. Possible with the `ant` CLI?**

It is. Once the agent has replied, list the session's events, choose the two message types, and extract the text:

```bash
ant beta:sessions:events list \
  --session-id session_01JZCh78XvmxJjiXVy3oSi7K \
  --type user.message \
  --type agent.message \
  --transform 'content.0.text' \
  --raw-output \
  --format auto
```

`--type` can be repeated, and each use names one event type to list. `--transform 'content.0.text'` selects the text of the first block in each message. `--raw-output` prints that text with no quotes. `--format auto` overrides the interactive explorer that list commands otherwise open in a terminal. The result is your message followed by the agent's reply as plain text.